**Glossary: five terms for working with preserved thinking in the Claude API**

Preserved thinking applies today to Claude Fable 5.2, Claude Mythos 5.2, Claude Fable 5.1, Claude Mythos 5.1, Opus 5.5+, Sonnet 5.5+ and Claude Haiku 5.5. Each `thinking` block carries a `signature` that records the `system` prompt, the `tools` and the messages before it, and the API checks that record when the block is sent back.

**Contiguous window.** The only subset of a conversation's original thinking blocks that the check accepts. You reach it by dropping a run from the front, a run from the back, or both. The front means the oldest blocks, or the oldest ones after a compaction block when there is one. Adjacent blocks within one turn count as one.

**Foreign prefix.** The failure `kind=unrelated` / `pattern=foreign_prefix`, raised when a block belongs to another conversation. No earlier turn was edited. Sessions are keyed wrongly, and the key is what to repair.

**Sanctioned boundary.** Compaction, the one place where the conversation prefix legitimately changes. Name it that way in your logs.

**Simple compaction.** The recommended client-side way to shorten a conversation. The next request begins with a summary in one plain user message, followed by the new user turn, and it replays no earlier turns and no earlier thinking. No thinking is left to fail the check. "Summarize the last N turns and drop the rest" belongs in this category too, as long as nothing older than the summary is sent verbatim.

**Trailing run.** What a strip-and-retry removes after a 400: the rejected thinking block and all thinking after it. One exception widens the strip. When the history holds `role: "system"` messages, or two messages in a row with the same role, every thinking block comes out.